**Issue the replacement only after the exposure is gone**

On workers that you operate for self-hosted Claude Managed Agents, new keys come second. If agents can read the server API key from the worker's environment variables, take it out first; afterward, change it along with your environment keys. If sandbox code could read the environment key, first redo the sandboxing setup and policy using the documentation in the new release's archive, and only then swap the key. That second case applies to workers that use the `srt` script.